Developers behind a Claude apps gateway may see Claude Code's own rate for a model ID, scaled by the `pricing.multiplier`, even though `gateway.yaml` has an override row for it. Where Claude Code recognizes the ID, the figure starts from the model's standard rate. The gateway, which sends rates to clients through the `modelPricing` managed setting from v2.1.268, has left that ID's row out. It does so when the first upstream serving the ID carries a `groups` list.